**Q: Need a cURL example for unlinking a customer via the Claude API. Which headers?**

This call uses the unlink endpoint for Linked billing in the Claude Platform OAuth beta. Set `ANTHROPIC_AUTH_TOKEN` to your operator service account's access token first.

```bash
curl https://api.anthropic.com/v1/user_profiles/uprof_01HV9Z/unlink \
  -H "authorization: Bearer $ANTHROPIC_AUTH_TOKEN" \
  -H "anthropic-version: 2026-10-21" \
  -H "anthropic-beta: user-profiles-search-2026-08-30" \
  -H "content-type: application/json" \
  -d '{"oauth_app_id": "clid_01ABcDeFgHiJkLmNoPqRsTuV"}'
```

Swap `uprof_01HV9Z` for the customer's user profile ID, and put your app's client ID in `oauth_app_id`. The `anthropic-beta` header is required for this endpoint. The call ends every connection of your app on that profile.